After shipping a fix to the sales team's plugin, an enablement manager wants to know which version people actually pulled down. So far he has been messaging reps one by one.

The Claude Compliance API answers this through the `claude_plugin_downloaded` activity on `GET /v1/compliance/activities`. It records that the archive of the plugin version a member was served was downloaded to install or update the plugin in one of the member's Claude apps: Claude in the browser, the Claude desktop app, Claude Code, or a cloud session. `marketplace_id` names the marketplace the plugin belongs to, and `plugin_id` names the plugin. The optional `plugin_version_id` gives the version whose archive was downloaded, and it is unset for a plugin that predates version records, so his report needs a fallback for empty values. Re-syncs are not recorded, so a missing record does not prove that a rep lacks the fix.